Laptop sessions appear in a ticketing company's engineering report, but the refactor that one developer handed to Claude Code to run in the cloud is nowhere in it. The report's author queried both families of session endpoints and got no match.

That result is expected from the Claude Compliance API. Claude Code cloud sessions run on cloud infrastructure instead of the user's machine, and neither the local nor the remote session endpoints return them. Runs of Claude Code cloud scheduled tasks (formerly routines) are cloud sessions too, so they are usually missing as well.

One exception applies. A cloud session that belongs to a project in the new projects experience is captured and comes back through the remote session endpoints. That coverage is in beta and requires a Compliance Access Key with `read:compliance_user_data`. The report should state that other Claude Code cloud sessions are outside its totals.